`transcripts_storage` is one of two storage fields set when the Claude Admin API turns on Enterprise Frontier Safeguards (EFS) for an existing workspace, and it names the same bucket as `safeguards_storage`. A single request attaches that bucket and turns off Anthropic Human Review. The spelling varies by SDK language:

| Language | Field names |
| --- | --- |
| Default spelling | `safeguards_storage`, `transcripts_storage` |
| Java, PHP | `safeguardsStorage`, `transcriptsStorage` |
| C#, Go | `SafeguardsStorage`, `TranscriptsStorage` |

EFS can't be turned on for the Default Workspace or a Legacy zero data retention workspace.